A dream object, as shown in the example response of the Claude API's beta List Dreams endpoint (`GET /v1/dreams`), has `type` set to `"dream"`. It also carries `id`, `status` (the example shows `pending`), the timestamps `created_at`, `ended_at` and `archived_at`, an `error` object with `message` and `type`, `inputs`, `outputs`, `instructions`, a `model` object with `id` and `speed`, `output_behavior`, `session_id` and `usage`.